**Am I right that Workato saw Claude as useful for more than plain text answers, like diagrams and such?**

Yes. Anthropic's case study on Workato, which covers how that company connects AI agents to business systems, reports that Workato's team observed Claude's ability to both generate and interpret structured outputs. The examples given are diagrams, mockups and summaries. In the same breath, the team noted that large projects can cause other models to time out or lag. Both points are the Workato team's own observations, offered as part of explaining why the company selected Claude as the foundation for its workflows.